A retry comes first and an administrator comes second when chats and projects don't copy over from Claude for Government Web. One failed attempt calls for trying again. Failures that continue, or content that turns out to be missing, are the cases to take to the administrator. This order applies to the import feature in Claude Desktop, reached through Settings under Import and export.